**Worked example: NPS analysis with Cowork at Thomson Reuters**

Asked by Anthropic for a Cowork workflow that had become routine, Thomson Reuters CTO Joel Hron chose product analytics on NPS data, which here consists of survey scores and written feedback. Cowork, Anthropic's agentic product for non-technical knowledge work, was in pilot at the company. It had been linked to real systems like Microsoft 365 from the start, so that its value could be tested on live files and not sandbox examples.

**Input.** The team supplies an Excel file holding the scores and comments, together with a clear prompt such as:

> "Compare performance across quarters, identify major themes in the comments, highlight what is changing, and draft a summary for a leadership readout."

**Processing.** According to Hron, Cowork can analyze the structured data and synthesize the qualitative feedback into themes tied to what the numbers show.

**Output.** The result is a structured analysis and a draft narrative, which can be shaped into a memo or a presentation.

**Review.** Hron was explicit that the draft "is not publish-without-review." Team members validate the numbers and refine the narrative. The gain is that they start from a reviewable draft instead of spending hours stitching spreadsheets and comments together by hand. He summarized the change this way: "The human role does not disappear. It moves up the stack."

The example involves the file types where Cowork surprised Hron. He said its ability to analyze, transform and generate everyday enterprise formats, especially spreadsheets and presentations, was extremely impressive even early on. Some employees who began as skeptics returned a couple of hours later to say, "I'm converted."